**Q: My understanding is that Zoom's Team Chat samples all keep their credentials in a `.env` file laid out roughly the same way. True?**

True, according to the Zoom plugin's Team Chat samples reference, which says all the samples use `.env` files with a similar structure. Five authentication variables come first: `ZOOM_CLIENT_ID`, `ZOOM_CLIENT_SECRET`, `ZOOM_BOT_JID`, `ZOOM_VERIFICATION_TOKEN` and `ZOOM_ACCOUNT_ID`. Third-party API keys such as `ANTHROPIC_API_KEY` and `UNSPLASH_ACCESS_KEY` appear only where applicable. Server settings close the file, with port 4000 and a development environment.

```bash
# Authentication
ZOOM_CLIENT_ID=
ZOOM_CLIENT_SECRET=
ZOOM_BOT_JID=
ZOOM_VERIFICATION_TOKEN=
ZOOM_ACCOUNT_ID=

# Third-party APIs (if applicable)
ANTHROPIC_API_KEY=
UNSPLASH_ACCESS_KEY=

# Server
PORT=4000
NODE_ENV=development
```